The **Encryption keys** list in the Claude Console is the first of two places an AWS KMS key goes during customer-managed encryption key (CMEK) setup on Claude Platform. You add the key to that list at the organization level. Then, on the Data retention page, you select a workspace and attach the key to it. That second action is permanent, since you can't remove the key from the workspace or replace it, and Anthropic can't recover the protected data if the key is deleted.